Given only a session ID from Claude Managed Agents (beta), you can list that session's files, such as those the agent wrote to `/mnt/session/outputs/`. The request goes to the files endpoint, `GET https://api.anthropic.com/v1/files`, and the ID is placed in the query string. Send `anthropic-beta: managed-agents-2026-04-01` together with `x-api-key` and `anthropic-version: 2026-10-21`. The query parameter that carries the session ID is named `scope_id`, so for session `sesn_abc123` the URL is:

```
https://api.anthropic.com/v1/files?scope_id=sesn_abc123
```